Postman, HuggingFace, Shopify, Goose and ElevenLabs were named in SEP-1865, the MCP Apps proposal of 2025-11-21, as adopters of one community project for Model Context Protocol interfaces. That project originated a bi-directional communication model and three content types: HTML, external URL and remote DOM. It showed that apps built on UI resources were viable and acted as a community playground for the UI spec and SDK. Its name is MCP-UI.